Tomasz, a technical writer, is drafting setup notes for his team. The notes cover a Claude Code plugin from an outside author's catalog, known as a third-party marketplace. His draft uses the GitHub path in both commands, including after the `@` sign, and a reviewer flagged it.

The two Claude Code commands identify the marketplace differently:

```
/plugin marketplace add <owner>/<repo>
/plugin install <plugin>@<marketplace-name>
```

Adding takes the repository, written as owner and repo. Installing takes the marketplace name, which is the value of the `name` field in that marketplace's `marketplace.json`. Tomasz can open `.claude-plugin/marketplace.json`, usually at the repository's root, and copy `name` into his install line. His notes should also send readers to Claude Code's "Plugin security and trust" guidance before they add it, as Anthropic doesn't review third-party marketplaces.